A plant manager at a small stamping shop is setting up Anthropic's Claude for Manufacturing plugin and gets asked where the plant's scheduled reports land. They don't land anywhere, because nobody has ever scheduled one, and she assumes setup ends there.

The plugin's `onboarding` skill tells Claude to treat missing exports as common and not a dead end. Claude's job at that point is to write an export request specification complete enough that the plant's IT can implement it without a follow-up call. It spells out:

- exact fields, with types and units
- file format and encoding
- naming convention
- landing path
- cadence
- the window each file covers
- what to do about late or corrected records

She hands that document to IT, and the scheduled files become the data that the plugin's skills read.